**Group and organization caps versus pooled budgets**

A group or organization cap in the Claude apps gateway is a per-seat default: each member inherits the cap individually. A $100 daily cap on the `contractors` group, for example, applies $100 per day to each member and is not a total for the group. A pooled budget is the separate feature that gives a whole group one monthly budget. Pooled budgets require v2.1.316 or later on each gateway replica.